**Hearing your draft prompt in Claude Code**

To hear the prompt you're composing in Claude Code, use your screen reader's read-current-line command. It works because the terminal cursor sits on the input caret. You also hear just the changed characters while you type or press `Backspace` at the end of the input line, since those are the only ones Claude Code writes. Both behaviors are part of screen reader mode, the opt-in plain-text interface that `claude --ax-screen-reader` starts for one session.